**Filling a `placeholder` by name in pptxgenjs**

The `placeholder` option puts content into a named region of a layout. Anthropic's pptx skill fills it like this, with no position, size or color:

```js
const slide = pres.addSlide({ masterName, sectionTitle })
slide.addText("…", { placeholder: "title" })
```

A misspelt name fails silently: a wrong `placeholder` gives a stray text box at 0,0, and a wrong `masterName` gives the blank layout. Only `title`, `body` and `chart` placeholders fill by name alone. `addImage({ placeholder })` takes the placeholder's x and y but not its size, so pass `w` and `h` too.